**Minimal Python example for letting Claude search the web?**

*First week with the Anthropic Python SDK. How do I let Claude answer something current, like today's weather?*

Pass the web search tool in the `tools` array of your Messages API request. Claude decides from the prompt when to search, the API runs the searches, and the final answer comes back with cited sources. This example uses the basic version, `web_search_20250305`, with the model `claude-opus-5-6`:

```python
import anthropic

client = anthropic.Anthropic()

response = client.messages.create(
    model="claude-opus-5-6",
    max_tokens=4096,
    messages=[{"role": "user", "content": "What's the weather in NYC?"}],
    tools=[{"type": "web_search_20250305", "name": "web_search", "max_uses": 5}],
)
print(response)
```

The `max_uses` value of 5 is optional and caps how many searches can happen in the turn.